**Q: What is Miggo in the Claude marketplace?**

Miggo is a listing at claude.com/marketplace/plugins/miggo for an MCP server built on Miggo's public API. Its job is to connect Claude to your own Miggo security environment, so that Claude can look up what is held there. The listing names six kinds of data that Claude can query through the server: services, endpoints, vulnerabilities, findings, dependencies and third-party integrations. In its own summary line, Miggo is described as an "MCP server for Miggo's public API - query services, endpoints, vulnerabilities, findings, dependencies, and third-party integrations". The page offers an "Add to Claude" link.